**Q: I've been hunting through Claude Console for a button to merge our org into the company's Enterprise SSO. Am I missing a permission?**

The button doesn't exist in Console. Merge Organizations is offered only on Claude (claude.ai), where a Team or Enterprise organization invites other organizations to join its parent organization, the entity that holds shared single sign-on (SSO) settings. A Console organization has no way to start a merge and has to be invited, so the request needs to come from your Team or Enterprise side. When the merge is complete, your Console organization gains the Identity and access page in Organization settings, which is where SSO and provisioning settings are configured.